The Markdown to Word plugin for Claude, made by Pagespool, produces a .docx file from pasted Markdown. According to its marketplace listing, that file has real headings, tables, footnotes and equations, and the person who receives it can go on editing the document in Word after the conversion.